Single-cell RNA-seq data stored with an `.h5ad` or `.h5` extension is in a format that one of Claude's skills is built to handle. Someone holding such a file who wants its quality checked and its low-quality cells filtered out can add single-cell-rna-qc, the quality control skill that covers both of these file types, to Claude.ai or Claude Code.